Upgrading a plugin wipes its install path, so cached reference data and run output kept there would be lost. To avoid that, state goes under a separate parent directory, `$HOME/.claude/data/healthcare` by default or whatever `$CLAUDE_HEALTHCARE_DATA` specifies, set once per run:

```bash
export CLAUDE_HEALTHCARE_DATA="${CLAUDE_HEALTHCARE_DATA:-$HOME/.claude/data/healthcare}"
```

Each skill adds its own name below that parent. For Anthropic's `fraud-detection` skill in anthropics/healthcare, the default result is `~/.claude/data/healthcare/fraud-detection/`, holding `data-cache/` and `out/`.